**Q: Our product team sends me everything from one-line questions to whole launches to ad copy. What does the product plugin in Claude for Legal have for that mix?**

The product-legal plugin in Anthropic's Claude for Legal repository has a command for each:

- `/product-legal:is-this-a-problem` gives a fast "is this a problem?" answer to quick questions.
- `/product-legal:launch-review` runs a full launch review against framework and calibration.
- `/product-legal:marketing-claims-review` reviews marketing copy for claims that need work.

The calibration is learned during setup. The plugin's cold-start interview, `/product-legal:cold-start-interview`, connects the launch tracker and learns calibration. Even the fast answers count as drafts for attorney review, since no Claude for Legal output is legal advice or a substitute for a lawyer.